**How do I turn thinking off on Claude Fable 5.1 for quick lookups?**

There is no off setting. Claude Fable 5.1 has a single thinking mode, adaptive thinking, and it is always on. In adaptive thinking the model itself decides how much to think, and you steer that depth with the `effort` parameter. If you leave `effort` unset on the Claude API, Claude Fable 5.1 uses `high`, so `effort` is the setting to adjust for simple requests.

Capping the reasoning with `budget_tokens` is not an alternative. That parameter belongs to extended thinking, the manual mode found on earlier Claude models, and extended thinking is not a mode that Claude Fable 5.1 offers.